Reading a Plugin version that belongs to a child organization is possible with a key created for all of a parent organization's linked organizations, as long as its scope is `read:org_audit` or `read:compliance_org_data`. The latter scope works only while the Compliance API is enabled. The caller identifies the child by UUID or by the ID that begins with `org_`. In the Claude Enterprise Plugins API's Get Plugin Version endpoint, that identifier goes in the `organization_id` query parameter.